**Choosing an architecture for a Claude Managed Agents integration. What are my options for getting session events out: push, pull, or both?**

Both. Claude Managed Agents gives you three delivery methods:

1. **Streaming.** Open `GET /v1/sessions/{id}/events/stream` and read Server-Sent Events (SSE) in real time.
2. **Polling.** Call `GET /v1/sessions/{id}/events`, which returns a paginated list of the session's events.
3. **Webhooks.** Anthropic POSTs session state transitions to an HTTPS endpoint that you run.

With the first two, your client makes the request. With webhooks, Anthropic makes the request, and the payload holds only IDs. Watch the paths, because the streaming and polling URLs differ only by the `/stream` suffix, and they behave very differently: the stream stays open, while the list returns immediately.